One long block of text drives an insurance broker's quote-comparison tool. Instructions, policy documents and the customer's question all run together, Claude is asked to do four jobs at once, and the developer knows only one fix, which is typing the important parts in capital letters.

There are more techniques available than that, and Anthropic gathers all of its prompting techniques for Claude in the "Prompting best practices" reference. The range it covers runs from clarity and examples to XML structuring, role prompting, thinking, and prompt chaining.

He can use those names as a reading list matched to his symptoms. For the jumble of documents and instructions, he can read about XML structuring and clarity. For the four jobs packed into one request, he can look at prompt chaining, which links several prompts in sequence. Examples, role prompting and thinking are covered in the same reference.